`azp` in a v2.0 Microsoft Entra token is the calling identity's client ID. An Anthropic federation rule for the Claude API matches it to authorize every workload that shares one app registration. For a managed identity, `azp` is unique to that identity, which makes it equivalent to `oid`. The default match is `oid`, the object ID, which authorizes one specific managed identity. Adding `tid`, the tenant ID, gives defense in depth, as the issuer URL already pins the tenant.